**Why deleting last turn's reminder costs cache reads**

Removing a reminder that was sent in the previous Claude API request alters message history, and prompt caching is a prefix match, so everything cached after that point is invalidated. The fix is to stop deleting. Write each reminder into the user message that returns tool output and leave it there for the rest of the conversation. Concretely, it is a text block positioned after that message's `tool_result` blocks. A turn-scoped `clear_at: "next_user_message"` system message is the alternative, on supported models behind the `mid-conversation-system-clear-at-2026-08-21` beta.